A caching sidecar for a hotel group's concierge bots passes its integration suite, but the suite runs against just one Claude model. Properties use Claude Haiku 5.5, Claude Sonnet 5.6, and Claude Fable 5.1, and the engineer wants a test that fails loudly whenever the sidecar alters a conversation in transit.

All three are models with preserved thinking. Changing the system prompt, tools, or an earlier message can make later thinking invalid, so the request fails the Claude API's prefix check and can get a 400 error. To test a library, proxy, or gateway, set `prefix_mismatch_behavior` to `"error"`. That value gives the error on every model with preserved thinking.

The engineer can run multi-turn conversations through the sidecar with that value set. Useful cases include a response with an empty-text thinking block and a history containing a `role: "system"` message, both of which must survive untouched.